Oliver is the only marketer at a small accounting firm. He sends the monthly newsletter, checks how it did, and keeps the firm's site and its seminar sign-up page current, all in HubSpot. He wants to know whether Claude can be connected to that side of his work.

Four tools, or named functions, in the HubSpot integration for Claude correspond to those jobs. Marketing email has two: `manage_marketing_email` and `get_marketing_email_analytics`. Web content has two more: `manage_website_page` and `manage_landing_page`. The integration's listing in the Claude marketplace also says it can analyze campaign performance across emails, landing pages and blog posts. Oliver can find it at claude.com/marketplace/plugins/hubspot and choose "Add to Claude."